An agricultural co-op shows farmers which morning briefings are active. After an old agent was retired on Claude Managed Agents, its briefing stayed on the list for weeks, because the page tracked only changes made through the co-op's own buttons.

Each briefing is a scheduled deployment, and deployments report their lifecycle through six webhook types:

- `deployment.created`: a scheduled deployment was created.
- `deployment.updated`: properties changed, such as an edited schedule.
- `deployment.paused`: the deployment was paused.
- `deployment.unpaused`: the schedule resumes.
- `deployment.archived`: the deployment was archived.
- `deployment.deleted`: it is permanently gone, with no object left to fetch.

`deployment.archived` would have caught the stale entry. It fires on direct archival, and also when the deployment is archived as a result of its agent being archived or deleted. An endpoint receives only the types it is subscribed to, so the co-op subscribes to all six in the Console under Manage -> Webhooks.